**I had a bunch of projects on the old Claude Design site and haven't touched them in a while. How do I keep them?**

Check the Help Center, and do it before the projects are deleted. Anthropic closed the separate Claude Design site, claude.ai/design, on December 14, 2026, when Claude Design became part of Claude. For anyone who still has projects from that site, Anthropic's changelog says the Help Center explains how to move or download them before they're deleted, so you have two routes for keeping your work. That applies to projects only. Chats and comments from claude.ai/design don't move over and can no longer be read.